**Why do some account events in the Compliance API Activity Feed show IP `0.0.0.0` and user agent `UNKNOWN`?**

Those are placeholders. They appear on account-level activities, meaning ones that belong to a member's account rather than an organization, when they were recorded for a member on an email domain that you have not verified. The feed could record such activities until about 17:00 UTC on November 13, 2026.

On these entries, `ip_address` is `0.0.0.0` and `user_agent` is `UNKNOWN`. For `claude_user_settings_updated`, every `previous_value` and `current_value` is also `null`.

Verifying the member's domain for your parent organization restores most of these details.